# Two comparisons for srt-proxy: mode and runtime

Anthropic's Sandbox Runtime can run its HTTP proxy alone, as srt-proxy, or as part of its full sandbox mode. The mode decides whether two tunnel limits can be set, and the runtime, Bun or Node, decides how srt-proxy bounds a request body on a connection.

## srt-proxy and full sandbox mode

| Limit | srt-proxy | Full sandbox mode |
| --- | --- | --- |
| TLS-terminated tunnels open at once | Fixed at 256; beyond it, a 503 is sent before the 200 to the CONNECT | Set with `network.tlsTerminate.maxTunnels` |
| Deadline for a tunnel's TLS handshake | Fixed at 10 seconds after the CONNECT; the tunnel is then closed and its slot freed | Set with `handshakeTimeoutMs` |

The other resource limits of srt-proxy are fixed as well.

## Bun and Node

srt-proxy relies on backpressure, meaning that the slower side sets the pace and the proxy does not buffer the difference. A slow upstream server holds back the client's upload, and a slow client holds back the upstream's response.

Bun needs extra handling. Its HTTP server for a handed-in connection keeps reading a request that has been paused, and it reports room to write while the socket's queue grows. Under Bun, srt-proxy therefore pauses the socket and watches the queue itself.

| Buffer | Bun | Node |
| --- | --- | --- |
| Request body per connection | 4 MiB | Bounded by Node's own backpressure |
| Data queued for the client per connection | 1 MiB | 1 MiB |
| Buffered request bodies and response queues, all connections together | 256 MiB | 256 MiB |